**How does cma-dispatcher find out that a session's worker finished? I'm trying to understand why it asks for `watch` on pods.**

That verb is the mechanism: `watch` on `pods` is how cma-dispatcher sees that the `worker` container in a sandbox pod has exited. The dispatcher gives each session of a CMA environment its own sandbox pod through Kubernetes Agent Sandbox, then observes the pod through the Kubernetes API.

On the claim path (`-claim-mode sandbox_claim`), the namespaced Role grants get, list and watch on `pods` in the core (`""`) API group. Pod watching also resumes after a dispatcher restart. If the pod that received a claim's last recorded handoff is still running its worker, it is watched, and if the worker has exited since, the sandbox is suspended.